No person has to sign in before a Zoom Team Chat bot can obtain its access token. The app posts to `https://zoom.us/oauth/token` with its client ID and secret in a Basic authorization header and this request body:

```javascript
body: 'grant_type=client_credentials'
```

This is the client_credentials flow, the authentication method of the Zoom Chatbot API. The user-level Team Chat API differs, as its authorization_code flow requires user login and consent. The Zoom plugin's team-chat API Selection Guide (anthropics/knowledge-work-plugins) cites the client_credentials flow to reject the idea that the Chatbot API needs a user to log in.